An agent sandbox with push access could skip human review with one command:

```bash
git push origin HEAD:main
```

Sentry would then resolve the issue at the next release, with no one having reviewed the fix. To prevent this, the server in the Sentry autofix quickstart for Claude Managed Agents refuses to run unless an active GitHub ruleset requires a pull request for `GITHUB_BASE_BRANCH`; it checks at startup and exits otherwise. A classic branch protection rule is rejected as a substitute, because repository admins are exempt from it by default and the GitHub token in use is usually an admin's.